Gareth, an administrator at a property management company, has just opened his automation's keyless Claude API login to every workspace. Before the analytics team relies on it in their own workspace, he wants to know whether anything else must be in place.

The login is a federation rule: it mints an OAuth access token for a target service account, scoped to a single workspace. Gareth widened it by setting `applies_to_all_workspaces` to true through the Claude API's beta Update Federation Rule endpoint. For rules enabled via `applies_to_all_workspaces` or `workspace_ids`, the target service account must be a member of the workspace that the token is scoped to. The account is implicitly a member of the default workspace, so nothing is needed there, but it must be a member of the analytics workspace. Rules that carry only the legacy `workspace_id` binding do not enforce this membership requirement.